For a post-incident review at a video streaming company, a reliability analyst needs more than a list of matching records. He wants errors counted per service, a ratio calculated from two of those counts, and only the groups above a threshold kept in the result. His company's observability data is in groundcover.

A request like this falls to `gcql-advanced`, a component of the groundcover plugin in the Claude marketplace. Its listing says that it composes non-simple gcQL, the language of groundcover queries, for groundcover's read-only public query tools. The listed uses include multi-pipe queries, grouped aggregations, multiple aggregations, math, joins or subqueries, and post-aggregation filters.

Each part of the analyst's request lines up with one of those uses. Counting per service is a grouped aggregation, the ratio is math, and dropping groups after they have been counted is a post-aggregation filter.